**Q: What will my customer actually see when I send them to approve Linked billing, and how is it decided which of their organizations gets the bill?**

On the approval page at `auth.claude.com`, the customer signs in to Claude if they aren't signed in already, selects the organization to link, and approves. Whichever organization they select is the one that pays. The list they choose from contains only the organizations of the Claude account that is signed in, so an organization that doesn't belong to that account isn't offered. Because the choice is the customer's, ask beforehand how their teams use Claude organizations. Linked billing is part of Claude Platform OAuth, which is in beta.